**Unit tests for `s3_session_store.py` (Claude Agent SDK for Python)**

`s3_session_store.py` is the reference S3 adapter for `SessionStore`, the protocol through which the Claude Agent SDK for Python mirrors session transcripts to a storage backend. Its unit tests use `moto` to mock S3 in-process. Install the optional `[examples]` dependency group first, because the tests skip themselves when that group is missing. The adapter lives in the repository's `examples/` directory as reference code and is neither packaged with the SDK nor maintained as production code.

```bash
pip install -e '.[dev,examples]'
pytest tests/test_example_s3_session_store.py -v
```